**Naming the project and workspace when archiving a thread on Google Cloud**

On Google Cloud (Anthropic managed), the example request that archives a Managed Agents session thread (beta) identifies its workspace in the URL, whereas the Claude Platform on AWS example does so with the `anthropic-workspace-id` header. The project sits in the URL as well, in a prefix shaped `/v1/projects/{project}/locations/global/workspaces/{workspace_id}/invoke/`. The credential is an access token printed by `gcloud`:

```bash
-H "Authorization: Bearer $(gcloud auth application-default print-access-token)"
```

The Archive Session Thread request built this way is sent to `claude.googleapis.com`.